**Q: If Claude Code stops to ask me something halfway through a reply, do the other edits and commands it had lined up still run once I answer? I worry my answer might come too late to matter.**

They don't run, as of Claude Code 2.1.345 (December 10, 2026). That version changed what happens after Claude asks you a question: any other actions it had planned in the same reply are dropped, and Claude decides again with your answer in hand. Suppose Claude asks which of two libraries you prefer and had also queued an install command in that reply. The queued command no longer runs, and Claude picks its next step after reading your choice.